**Q: I thought the worst outcome of editing my system prompt mid-conversation was a cache miss. Can the Claude API actually reject the request?**

Yes, it can. When the conversation sends an earlier thinking block back, a system prompt edit can get a 400 error on Claude Fable 5.1, Claude Opus 5.5, Claude Sonnet 5.5, and Claude Haiku 5.5, because of the API's prefix checks on thinking blocks. Anthropic's October 2026 cache tests did price such edits as accepted requests. Each request in the October 20 test returned an earlier thinking block and left `prefix_mismatch_behavior` unset, and the API let the failing thinking blocks through. Those results show what the edit costs in cache writes, and they don't guarantee that your own edit will be accepted.